**Q: An automatic resume failed partway through a long turn on my message thread. If I retry, it picks up where it left off and I only pay for the rest, correct?**

No. On a message thread (beta) in the Anthropic Python SDK, an automatic resume is the follow-up request that continues a turn that stopped early. After one fails, or after you leave its stream, trying again starts the call over. The output is billed again, and tools can run again, so consider what your tools do when executed a second time before you retry. One more step applies if you gave the thread a resumption token: when the thread didn't keep your message, pass the token again on the retry.